What should a finished pricing report be checked for? A developer at an e-scooter rental company faces an empty file where the grading criteria belong.

Claude Managed Agents grades a `user.define_outcome` deliverable against a rubric that the developer supplies, and this TypeScript starter rubric suits a competitor-pricing report:

```typescript
const STARTER_RUBRIC = `# Report rubric - starter, tune the criteria
- Output is a single \`report.md\` in /mnt/session/outputs/
- Every claim cites a source URL
- Includes a summary table with one row per competitor
- Prices are current as of the run date and each row says where it was read from
- No placeholder text, TODOs, or empty sections remain
`;
```

The first line fixes location and format. The citation and price lines cover sourcing, the table line covers structure, and the last line covers completeness. These criteria are meant to be tuned, so the scooter team might add one asking for both unlock fees and per-minute rates.